The Todoist plugin for Claude lists six project tools on its Claude marketplace page. They are `add-projects`, `find-projects`, `update-projects`, `project-management`, `project-move` and `find-project-collaborators`. The first three pair the verbs add, find and update with projects, two more begin with `project-`, and the last one refers to a project's collaborators. These six make up a quarter of the plugin's 24 tools.